A virologist's conversation in the Claude Science desktop app stopped midway, and a **Chat paused** card appeared, as happens when Claude's safeguards pause a chat. A friend at another company had told her to click a link on that card to tell Anthropic about it. Her card had no such link, and she reported it to IT as a bug.

Nothing was broken. Her organization has customer-managed encryption keys (CMEK) enabled, and in those organizations the app hides the **Send feedback** link on the **Chat paused** card. Safety feedback, which consists of an optional comment and a copy of the conversation, isn't accepted from organizations with CMEK, nor from those with HIPAA compliance.

Access to the standalone app ended on December 16, 2026 (January 8, 2027 for Enterprise).